**What `managed-agents-2026-04-01` and `2026-10-21` are in a vault archive request**

Two dated values show up in the sample curl requests for archiving a vault, the Claude API object that holds credentials for agents in sessions. The value `managed-agents-2026-04-01` is the beta identifier and belongs in the `anthropic-beta` header. The value `2026-10-21` is the version and belongs in the `anthropic-version` header. In curl they are passed to the beta endpoint `POST /v1/vaults/{vault_id}/archive` like this:

```bash
-H 'anthropic-version: 2026-10-21' \
-H 'anthropic-beta: managed-agents-2026-04-01'
```